`scope` is an optional field on a `wag` credential, the vault credential for workload authorization grants in Claude Managed Agents (a by-request Claude API beta). It lists the OAuth scopes to request, separated by spaces. A credential requesting one scope includes:

```json
"scope": "tickets:read"
```

The value is a request: the MCP server's authorization server determines which scopes it grants. When `scope` is omitted, the authorization server either applies its default scope or refuses the request.